**Q: We still run `claude-haiku-4-5-20251001` and `claude-sonnet-4-6`. Is thinking reserved for the biggest, newest Claude models?**

No, both of yours support it. Thinking is the work that Claude does before it answers, and these model IDs support the feature:

- **Haiku:** `claude-haiku-5-5`, `claude-haiku-4-5-20251001`
- **Sonnet:** `claude-sonnet-5-6`, `claude-sonnet-5-5`, `claude-sonnet-5`, `claude-sonnet-4-6`
- **Opus:** `claude-opus-5-6`, `claude-opus-5-5`, `claude-opus-5`, `claude-opus-4-8`, `claude-opus-4-7`, `claude-opus-4-6`, `claude-opus-4-5-20251101`
- **Fable:** `claude-fable-5-2`, `claude-fable-5-1`, `claude-fable-5`
- **Mythos:** `claude-mythos-5-2`, `claude-mythos-5-1`, `claude-mythos-5`, `claude-mythos-preview`

That makes 20 models across five families. Two of the IDs carry a date suffix, `claude-haiku-4-5-20251001` and `claude-opus-4-5-20251101`, so copy those in full.